**Split metadata and the three authorization server cases**

Split metadata is one of two things to check when the OAuth authorization server of a Claude Enterprise MCP tunnel's server is inside your network or its source-IP allowlist blocks Anthropic. The other is whether that authorization server has a route on the tunnel.

* **No route:** set up OAuth sign-in in place of the standard connector steps.
* **Route, no split metadata:** set the Tunnel OAuth configuration in their place.
* **Route and split metadata:** use the standard steps once `authorization_servers` in the MCP server's `/.well-known/oauth-protected-resource` lists that route's hostname. Edit that document if it doesn't, or sign-in can fail.